`toolAliases` can put an MCP (Model Context Protocol) tool in place of the `Bash` tool in the Claude Agent SDK for TypeScript. Version 0.3.348 changed how auto mode treats such a substitute: it checks the MCP tool in the same way as it checks `Bash`. Aliasing an MCP tool to `Bash` therefore brings the `Bash` check along with it.